When two requirements meet, namely access to Claude's most capable models and keeping encrypted prompts, responses, and model reasoning (Sealed Safety Data) inside your own cloud account, the option to pick is Enterprise Frontier Safeguards (EFS). Choosing this beta offering for eligible organizations also means your staff handle Safety Cases, which are the cases that automated safety monitoring flags. In-house review and customer-owned storage are both included in EFS.